**Claude Enterprise Admin API: member operations are read-only, right? List and look up, nothing else?**

No, the API can change members as well as read them. As announced in Anthropic's Claude changelog on July 14, 2026, the Admin API beta supports four operations on the members of a Claude Enterprise organization. Two are reads: listing the members, and finding a single member by email address. The other two make changes: assigning a member a different role, and removing a person from the organization. These member requests need no beta header, even though the feature was released in beta.